Skills, MCP and memory are not replacements for each other, in the view of Vercel's Chief of Software, Andrew Qu, because each one supplies coding agents with more context. Vercel's own packaging reflects that position. The company bundles its MCP, its skills for Vercel libraries and the Vercel platform, and built-in sub agents into one product that it ships as the Vercel plugin for Claude Code.